**Questions an Owner Might Ask About Claude's Sensitivity Label Blocking**

*What is it, and which plan has it?*
Sensitivity label blocking is a setting under which Claude won't read files and email carrying Microsoft Purview sensitivity labels that an organization blocks. Anthropic announced in the Claude changelog that the feature became generally available on the Enterprise plan, though it isn't available to some organizations.

*Is it already running for an Enterprise organization?*
Not unless someone has enabled it, because the default is off. Turning it on is a task for an Owner, and the control sits at Organization settings > Data and privacy > Blocked sensitivity labels.

*Does it affect only members of the Claude organization?*
No. For the Microsoft 365 connector, the setting follows the Microsoft tenant. After an Owner switches it on, it applies to everyone who uses the connector with an account from the organization's Microsoft tenant. A person who has an account in that tenant but doesn't belong to the Claude organization is covered too when using the connector.

*Can it take the place of existing access controls?*
Anthropic says it shouldn't. The company describes label blocking as a best-effort filter, and the filter depends on the labels that Microsoft reports. Not all files or surfaces are covered, so the setting isn't meant as a replacement for the organization's own access controls.